Every minute, a parcel-tracking portal sends Claude a tiny probe request to confirm the integration still answers. Those probes now crowd the trace viewer and bury the customer-facing calls that the on-call developer needs to inspect. Someone proposed filtering the noise out afterwards with a script.

The Anthropic PHP SDK has a simpler switch. Passing `false` as the `openTelemetry` named argument of the `Client` constructor turns OpenTelemetry spans, the timed records that make up a trace, off for that single client. The portal can give the probe its own client and leave the main one alone:

```php
use Anthropic\Client;

$client = new Client();                          // customer-facing calls
$probeClient = new Client(openTelemetry: false); // probe calls, no spans
```

The setting belongs to `$probeClient` only, since it is chosen per client at construction.